Pub-quiz rounds come from a generator in which Claude writes "END" after a finished round and "STOP" when a topic has run dry. The developer needs different follow-up for each marker and would like to avoid guessing from the text.

The Claude Messages API reports this directly. Custom markers go in the request's `stop_sequences` list. When Claude emits one, the response has `stop_reason: "stop_sequence"`, and a separate field named `stop_sequence` identifies which one fired. The first field gives the kind of ending, and the second gives the specific marker.

```python
client = anthropic.Anthropic()
response = client.messages.create(
    model="claude-opus-5-6",
    max_tokens=1024,
    stop_sequences=["END", "STOP"],
    messages=[{"role": "user", "content": "Write a quiz round on rivers, then say END"}],
)

if response.stop_reason == "stop_sequence":
    print(response.stop_sequence)
```

The Python code checks `stop_reason` first and only then reads `stop_sequence` to choose the follow-up.